Anthropic can refuse requests through a self-hosted Agent Proxy for Claude Code when they depend on certain saved values. Four kinds are affected: tokens for an OAuth sign-in, tokens made from a saved private key or service account key, header values added by a rule in a bundle, and secrets saved in the organization's settings. This is not the default. The refusals happen when the proxy has told Anthropic that it won't accept those values, which it does if its environment has `SELF_HOSTED_AGENT_PROXY_ACCEPT_INLINE_SECRETS` set to `false`.